**Does the removal request need a version header?**

Lucía is reviewing a teammate's pull request at a travel startup. The new shell step takes a workspace off a telemetry destination's list, where a telemetry destination is the place that spans are sent to. She sees no version header and wonders whether one is required and what value it should carry.

For the Claude API's Remove a Telemetry Destination Workspace endpoint, `anthropic-version` is an optional string header. Anthropic's reference examples do send it, with the value `2026-10-21`, on the Claude API, on Claude Platform on AWS and on Google Cloud (Anthropic managed). Lucía suggests matching them:

```bash
curl https://api.anthropic.com/v1/organizations/telemetry_destinations/$DESTINATION_ID/workspaces/$WORKSPACE_ID \
    -X DELETE \
    -H 'anthropic-version: 2026-10-21' \
    -H "Authorization: Bearer $ANTHROPIC_API_KEY"
```

Her review note marks the header as optional for this endpoint and records `2026-10-21` as the example value.